**When the Claude Code Discord plugin splits a long answer into several messages, only the first piece is attached to my message by default. Have I got that right?**

You have. The setting is `replyToMode`, which controls threading when a long response is split into chunks. Its default, `first`, threads only the first chunk under the inbound message. Two other values exist: `all` threads every chunk, and `off` sends all of the chunks standalone. You change it with `/discord:access set <key> <value>`, so threading every piece looks like this:

```
/discord:access set replyToMode all
```

Replies get split once they pass the threshold in `textChunkLimit`, whose ceiling is Discord's 2000-character limit.